Someone building a game in RPG Maker MV or MZ who wants Claude to locate the project's bugs and show the fix for them can find a plugin for that job in the Claude marketplace on claude.com. By its own listing it costs nothing and is read only. Its publisher is oasis-b, and its name is Living World Kit Lite for RPG Maker.